**Reference: the RailCore connector's tools, compared by group**

The Claude marketplace listing for RailCore, a connector that answers Indian Railways questions in Claude, names 24 tools. They can be sorted into three groups.

| Group | Count | Tools |
|---|---|---|
| Trains, stations and schedules | 11 | `accessibility_help`, `find_station`, `find_train`, `find_trains_between`, `food_at_halts`, `get_coach_position`, `get_live_train_status`, `get_station_board`, `get_train_schedule`, `rush_signal`, `stations_near` |
| Seats, fares and PNRs | 6 | `check_pnr_status`, `check_seat_availability`, `find_confirmed_seats`, `get_fare`, `stop_tracking_pnr`, `track_pnr` |
| Trips, watches, preferences and others | 7 | `get_my_preferences`, `list_my_trips`, `list_my_watches`, `railmadad_complaint_draft`, `read_ticket_text`, `set_my_preferences`, `stop_watching_train` |

The first group is the largest. It matches the journey-planning information RailCore describes: a train's timetable, the halts where food is available, the stations close to a given place, and an indication of how busy trains look around a date.

The second group concerns seats, fares and the PNR, which is the reference for a booking. It pairs `track_pnr` with `stop_tracking_pnr`, and it keeps `check_seat_availability` and `find_confirmed_seats` as separate tools.

In the third group, four names contain "my": `list_my_trips`, `list_my_watches`, `get_my_preferences` and `set_my_preferences`. The remaining three are `stop_watching_train`, `read_ticket_text` and `railmadad_complaint_draft`.